# Briefing: the names used for RBAC Role permissions in the Claude API

The Permissions page of the Claude API's organization RBAC roles reference uses several similar-looking names. RBAC is short for role-based access control, and each name below refers to a different thing: an object, an operation or a parameter.

| Name | Kind | Meaning |
|---|---|---|
| `RBACRolePermission` | Object | Represents an RBAC Role Permission |
| List RBAC Role Permissions | Operation | Lists the permissions that an RBAC Role grants |
| `rbac_role_id` | Path parameter | Identifies the role whose permissions are listed |

The object's identifier is the phrase "RBAC Role Permission" written without spaces, in the singular. The operation's title uses the plural, "Permissions", as does the last segment of its path.

List RBAC Role Permissions uses the GET method:

```
GET /v1/organizations/rbac_roles/{rbac_role_id}/permissions
```

Read from left to right, the path begins at `/v1/organizations`, moves to `rbac_roles`, narrows to a single role through `{rbac_role_id}`, and ends at `permissions`. The braces mark the one variable part, where the caller inserts the ID of the role in question. Every other segment stays the same from one request to the next.

Spelling differs between the object and the URL. `RBACRolePermission` joins capitalized words together, while `rbac_roles` and `rbac_role_id` are lowercase with underscores.